**The `/model` confirmation prompt in Claude Code**

Running `/model` at the terminal sometimes makes Claude Code ask for confirmation before it switches. The prompt appears only when two conditions both hold: the prompt cache is still warm, and the model you picked did not produce the last response. Cache entries expire after a period of inactivity, and each model has a separate cache, so a switch makes the next request reread the full history uncached. A PreModelSwitch hook can change this behavior by requiring the confirmation or by skipping it.